**What pressing thumbs up or thumbs down in Claude means for storage**

Five years is how long Anthropic keeps the data tied to a piece of feedback from a Claude Free, Pro or Max user. Clicking the thumbs up or thumbs down button counts as providing feedback, and so does sending a bug report. Anthropic's retention terms for consumer products list this category on its own, under the name feedback data.